A historian is building a small research assistant for her archive of letters. It answers questions well enough, but she cannot tell which line of which letter each answer came from, so she ends up rereading everything to check.

Citations, an API feature that Anthropic announced on June 23, 2025, is aimed at this problem. It lets Claude ground its answers in source documents, meaning the texts that the user supplies. Claude gives detailed references to the exact sentences and passages it used to generate a response. Anthropic says this leads to more verifiable, trustworthy outputs. The announcement listed the new Claude 3.5 Sonnet and Claude 3.5 Haiku as the supported models. With either one, the historian could supply her letters as documents and follow each reference back to the passage behind a claim.